**Why a Beta MCP extension can change without Core Maintainer review**

Core Maintainer review takes months, and requiring it for each edit would stall work on Model Context Protocol (MCP) extensions. A Beta extension therefore iterates on the approval of its Extension Maintainers alone. The full review happens once, at the door: an extension needs a SEP to become Beta, as that is the point where the project first lends its name to the design. SEP-3392, created 2026-09-25 under the title Extension Lifecycle, draws this line between entry and iteration.